Mei supports a warehouse team's terminal assistant and has two reports in her queue. One user's assistant fails at launch. Another sees a bracketed failure line in the middle of an answer. The assistant is the client from the Rust version of the Model Context Protocol (MCP) "Build an MCP client" tutorial.

The first report shows `Unable to list tools from server`. For this one, Mei should verify that the MCP server starts successfully and that it communicates over stdio (standard input and output).

The second shows `[... failed: ...]` in the output, which means the server rejected a tool call. The client also passes that message to Claude as a failed `tool_result`, the reply to Claude's tool request, so a retry with different arguments may follow.